# Text, labels or bytes: three views of an upload in Inference hooks

A member of a Claude Enterprise organization uploads a document on claude.ai. What the organization's AI security server, the HTTPS service that Inference hooks call for a verdict, learns about that document depends on which check is running.

**Extracted text.** A prompt check can include the attachment's metadata and the text extracted from it. It never includes raw file or image bytes. A screenshot of a page is therefore not inspected by prompt checks, and for a mixed document the transcript might hold just the portions Claude reads as text. This view feeds the most common deployment, data loss prevention (DLP), where the server passes the transcript to a DLP scanner and denies prompts carrying regulated or classified material.

**Sensitivity labels.** File checks, which are in beta and need **Check files** on, fire a `file` event for a covered upload before it is stored. The server can allow or deny the file by its Microsoft Purview sensitivity labels (MIP labels). This works with **Send file content** left off.

**The whole file.** A file frame holds the full file only if an Owner turns on **Send file content**.

An organization that already applies MIP labels can decide on covered uploads from the labels alone, without receiving the files. It still has to account for coverage: file checks reach only some uploads on claude.ai, they don't see every way that content gets to Claude, and their scope is narrower than the hook on conversations.

Whichever view the server uses, its answer is allow or deny. Redacting or rewriting a prompt is not supported.